`/etc/resolv.conf` is the file to inspect on Linux and on WSL when Claude Code reports `Unable to connect to API` while `curl -I https://api.anthropic.com` works. Look in it for a nameserver that can't be reached. WSL deserves particular attention, since it can inherit a broken resolver from the host machine. A working `curl` paired with a failing Claude Code usually points to something between the runtime and the network.